**Worked example: a GitLab branch with Claude Code 2.1.257**

Consider a developer whose repository is on GitLab and whose team uses Claude Code's self-hosted runner. Three changes in version 2.1.257 affect the path from a paused session to a reviewed merge request.

**Preparing git on the runner.** The runner's git setup is done with this command:

```bash
claude self-hosted-runner --configure-git
```

As of 2.1.257, the command also enables git push negotiation. Suppose the clone is stale and a session creates a new branch. The first push of that branch uploads only the new commits instead of the whole tree.

**Picking up earlier work.** The developer has an earlier session and wants it to carry on in the background:

```bash
claude --resume <session-id> --bg
```

Nothing is running that session, so Claude Code continues it under its own ID. Earlier versions silently started a copy at this point. In the cases where a copy is still made, version 2.1.257 announces it.

**Posting the review.** With the merge request open, the developer runs the review command inside Claude Code:

```
/code-review --comment
```

Before this release, the command reported a GitLab merge request as an unsupported target. It now posts its findings on the merge request through `glab mr note`.